**Q: My mental model is that Claude caches the system prompt first, then tools, then the conversation. Right?**

Swap the first two. Prompt caching on the Claude API covers the full prefix in this order: `tools`, then `system`, then `messages`. The cached prefix ends at the block designated with `cache_control`, and that block is itself included. Suppose a request has tool definitions, a system prompt and three messages, with the marker on a content block in the second message. The cached prefix consists of the tool definitions, the system prompt, the first message, and the second message up to and including the marked block. The third message comes after the breakpoint and falls outside that prefix.